**Listing and deleting telemetry destinations in Rust**

*Rust SDK, org telemetry destinations: how to list them and drop one? Is it `remove`?*

It's `delete` for the destination itself. In the Anthropic Rust SDK, `client.organization().telemetry_destinations().list(TelemetryDestinationListParams)` sends `GET /v1/organizations/telemetry_destinations` and, when awaited, returns `Page<TelemetryDestination>`. To get rid of one, call `client.organization().telemetry_destinations().delete(TelemetryDestinationDeleteParams)`, which sends `DELETE /v1/organizations/telemetry_destinations/{destination_id}` and returns `DeletedTelemetryDestination`.

The name `remove` belongs to the nested `telemetry_destinations().workspaces()` resource, where it acts on one of a destination's workspaces and returns `DeletedTelemetryDestinationWorkspace`. For deleting the destination, use `delete` and expect `DeletedTelemetryDestination` rather than `TelemetryDestination`.